A CI pipeline that needs structured output from Claude Code can run `claude -p "<prompt>" --output-format stream-json | your_command`, which pipes the stream-json output to another command. A pre-commit hook that fixes lint errors can run `claude -p "fix lint errors in src/" --allowedTools Edit,Write`, naming Edit and Write as the allowed tools. Both commands use headless Claude, which the claude-automation-recommender skill in the claude-code-setup plugin (anthropics/claude-plugins-official) recommends for automated pipelines.